Building an inventory of a Claude Enterprise tenant means listing its linked organizations, members, roles, and directory groups, then reading the effective settings of each organization. A related need is feeding Security posture page changes to a SIEM or another security tool. Anthropic's Compliance API supports both kinds of work.